Quoting a rooftop solar job, an installer's agent spins off a helper to estimate panel layout. The helper makes its own Claude API call with the full conversation, but uses a trimmed instruction block and fewer functions. It never reads what the main agent cached.

Such a side computation is a fork, a category that also covers summarization and compaction. Prompt caching matches the exact prefix, so a fork that rebuilds `system`, `tools` or `model` with any difference misses the parent's cache entirely. The helper should copy all three verbatim and put its own task last, as in this Python sketch:

```python
fork = {
    "model": parent["model"],
    "tools": parent["tools"],
    "system": parent["system"],
    "messages": parent["messages"] + [
        {"role": "user", "content": "Estimate the panel layout."}
    ],
}
```

Moving the helper to a different model would also miss, because caches are model-scoped.